**Q: I passed `--transform-error` to the `ant` CLI and still got the complete error body dumped on my screen. Bug?**

Probably not. When the expression given to `--transform-error` matches nothing in the error response, the `ant` CLI prints the whole response body, so check the path you supplied. A path that reaches the error's message text is `error.message`:

```bash
ant beta:agents retrieve --agent-id agent_011CZZVDfwpymJkThABEftc3 \
  --transform-error error.message --raw-output
```

For background, `--transform-error` and `--format-error` are the error-side counterparts of `--transform` and `--format`. They behave the same way as those two flags, except that they act on the error responses that the Claude API returns. The result is written to stderr, and the command exits with code 1.